Domain knowledge about an old codebase can be written down so that any Claude instance is able to load it. The vehicle for this is the skill, an open format that supplies agents with capabilities and expertise. Building up a library of such skills is one of the recommendations for legacy-codebase developers made by Brendan MacLean, who is principal developer of Skyline, the open source protein analysis tool from the MacCoss Lab at the University of Washington.